Field sellers at Cox Communications move between customer visits, and a feature in development as of June 29, 2026 was meant to let them dictate notes along the way while the system enriched the opportunity and updated Salesforce. According to Anthropic's case study of that date, this work belonged to SAMI, Cox's Claude-based sales agent. Order-fulfillment specialists get help organizing and executing their work from the same family of agents, which Cox named "ami," French for friend.